A security-minded developer is extending the tool code in Anthropic's TypeScript SDK and wants to add checks everywhere: one that compares what the model sent with the tool's declared input shape, and one that stops file access outside the working folder. She asks which belong in the SDK.

The CLAUDE.md in anthropics/anthropic-sdk-typescript counts "Validating what the API validates" among its common mistakes. Its example is her first check: contributors should not re-validate the tool input the model sent against its schema. Her second check is different. A path outside the working directory is something the API never sees, so a client-side check covers it.

She drops the schema check and leaves path checking on the client side. The same rule mentions `AgentToolContext.maxFileBytes` and describes it as a configurable cap.